**Q: How do I add a row to a Notion database through the API, and will updating one field later wipe the others?**

A row is a page, so you create it with `POST /pages`. The notion-api skill (notion plugin, anthropics/claude-tag-plugins) gives the body as `{parent, properties, children?, icon?, cover?}`. The `parent` decides what you get: a `data_source_id` makes a row in that data source, the part of a database that owns its schema and rows, and a `page_id` makes a sub-page. `children` may hold at most 100 blocks.

Updating one field leaves the rest alone. `PATCH /pages/{id}` takes `{properties?, archived?, icon?, cover?}`, and any property that you omit from the body stays unchanged.